A connection that drops during a streaming response, and one that stays open without sending more data, are each described in different words depending on the Claude Code version. From v2.1.227, the drop reads `Connection lost mid-response` and the stall reads `The response stopped arriving`. On earlier versions, the same two failures appeared as `Connection closed mid-response` and `Response stalled mid-stream` respectively.